**Q: I uploaded a plugin with `POST /v1/organizations/plugins`. How can I tell whether its content scan is finished?**

Look at `content_scan.status` in the Plugin object that Create Plugin returns. This endpoint belongs to the Plugins API, which is available to Claude Enterprise organizations only. The field has three values:

- `processing` while a scan is running.
- `completed` when the scan ran to completion.
- `errored` when the scan could not run.

The verdict is a separate field, `content_scan.assessment`, and it is set only when `status` is `completed`. A finished scan looks like this:

```json
"content_scan": {
  "assessment": "warn",
  "reason": "credential_exposure",
  "status": "completed"
}
```

The whole `content_scan` object is null when the served version has not been scanned, so check for null before reading `status`.